The average grade for a podcast show-notes writer dropped sharply between two test runs with the same prompt. Looking closer, the developer found that four long episodes had hit the script's time limit and been entered as 0, as though Claude had written bad notes.

When the per-case wall-clock ceiling (a cap on total time for one test case) fires in a Claude app's eval runner, the case is failed and recorded as a timeout, not scored as zero. Attempts that end before producing a scorable output go in the `errors.jsonl` sidecar with their failure class, outside `results.jsonl`.

The ceiling has a limit of its own. It frees the concurrency slot and stops further retries, but it cannot abort the underlying Claude API request. The four timed-out calls may have kept running in the background after the script moved on.